Before estimating the work, a developer at a telecom provider wants to know how large the surface is for a command-line wrapper that manages the company's Claude add-ons. For a Claude Enterprise organization, that surface is the Plugins API: 18 endpoints over five resources, called with an Enterprise Admin API key.

- **Plugins** (5 endpoints): list, upload, look up, choose the served version, delete.
- **Plugin versions** (4): history, upload, look up, download files.
- **Installation settings** (3): read, set or remove who can use an organization-owned plugin.
- **Shares** (1): read who a member shared their own plugin with.
- **Plugin marketplaces** (5): find an ID, look one up, set the default installation setting, and two validation checks.

The first four resources sit under `/v1/organizations/plugins`, and the fifth sits under `/v1/organizations/plugin_marketplaces`, so the wrapper maps neatly onto five subcommands.